**Two IDs are needed to follow a thread**

A logistics contractor, Tomasz, saved only thread IDs in his database when he set up Claude Managed Agents (beta) on Amazon Bedrock. Now he wants to follow one thread live and finds he can't complete the URL from what he stored.

The Stream Session Thread Events endpoint takes two path parameters, both strings. `session_id` is the unique identifier of the session the thread belongs to, and `thread_id` is the ID of the thread to stream events from. Both sit in the path, session first:

```text
https://bedrock.$AWS_REGION.amazonaws.com/anthropic/v1/sessions/$SESSION_ID/threads/$THREAD_ID/stream
```

Tomasz adds a column for the session ID next to each thread ID. With the pair in hand, he can build the `GET` request and receive that thread's events as server-sent events.